**`claude_code_version_too_old`**

`claude_code_version_too_old` is the error code on a 400 response that the API returns when the Claude Code version making a request is below a required minimum. The minimum comes from one of two places: the selected model requires a newer version, or a newer version is required for the organization. The message text says which minimum applies. The per-model form says that Claude Code `does not support this model`, and the organization-wide form says that a version `or later is required for your organization`.